**I always tell my team that Claude API prompts and outputs aren't retained, full stop. Someone said there's a 30-day exception. Which of us is right?**

Your statement describes the default, and your teammate has spotted the exception. Conversation content, meaning the prompts you send and the outputs Claude generates, is by default not retained on the Claude API.

The exception applies to a category Anthropic calls Covered Models. Using one of them requires 30-day retention, unless your organization qualifies to use those models with zero data retention (ZDR). A more accurate line for your team would be: no retention of conversation content by default, 30 days for Covered Models, and zero retention on Covered Models only for organizations that qualify.